**`file:` and `env:` values for the Agent Proxy in Kubernetes**

`file:` and `env:` are two kinds of source that an entry in the secrets file of Claude Code's self-hosted Agent Proxy can name. When the proxy runs in Kubernetes, both come from Kubernetes Secrets:

- A `file:` value comes from a Secret mounted read-only as a whole volume. A `subPath` mount is unsuitable because it doesn't update.
- An `env:` value comes from `secretKeyRef`.

Keeping the Secret itself current is your job: use your own sync in place of the root script for other secret managers.